Managing datasets, training models, running inference and building workflows are four jobs that an AI agent can take on after it is connected to Roboflow. A fifth is helping to build the user's computer vision pipeline with less friction. These claims come from the Roboflow listing in the Claude marketplace, which says the connection supplies Roboflow tools and skills and makes the agent a "computer vision expert."